User profile management on Claude Platform happens in the organization that serves your end customers, and each user profile represents one of those customers. Creating or managing one takes an access token for that organization with the `workspace:developer` scope, which Workload Identity Federation can supply, for example. The credential must also have the developer role or higher. An Admin API key isn't needed. Sending a user profile's ID on a request demands less: any credential from the same organization that can call the Messages API will do.